Do not clear your queue of session IDs when the Claude Compliance API rejects all calls for local sessions (sessions on users' machines), even `GET /v1/compliance/apps/sessions/local`, because the endpoints are unavailable. The IDs should wait for your next scheduled run. A failure that persists goes to your Anthropic representative together with the `request-id` header from the response. This procedure applies to the 404 whose message reads `Local sessions are not available.`